Late on a Friday, a wholesale florist decides that its ordering agent must stop using a supplier's tool. The on-call developer's instinct is to wipe the vault that holds the agent's access settings.

With workload authorization grants, a beta feature of self-hosted Claude Managed Agents, that move does not end the calls. The `wag` credential is what has the server obtain an OAuth token for the agent. If the credential or its vault is deleted or archived, running sessions go on calling the MCP server, using another credential or none at all. Both should be left in place.

Access is stopped elsewhere. The developer begins by removing the MCP server's entries and toolsets from the agent and its listed subagents, which makes new calls under the grant fail. Refusal and revocation at the authorization server, a server restart and revoking other credentials follow.